**Someone zipped a labeled spreadsheet and our Inference hooks label rule didn't fire. I thought Anthropic scanned every upload for labels?**

It reads Microsoft Purview sensitivity labels from Word, Excel, PowerPoint and PDF files. For kinds of file it doesn't read labels from, such as images and text files, the file frame sent to your AI security server has `sensitivity_labels.type` set to `not_applicable`. Putting a labeled file inside a ZIP file is one way a person can cause that answer, which matches what you saw. Labels tell you nothing about such a file, so choose allow or deny from the frame's other fields, plus the file's content if you have **Send file content** on. File checks are a beta part of Inference hooks, which is available to Claude Enterprise organizations.